Nobody on a real-estate listings team wrote anything to shrink their Claude API uploads, yet a new hire proposes a week of work to send only the newest buyer question on each turn. She searched the repository and found nothing that does this today.

The feature she has in mind is a message thread, which lets each call after a conversation's first send only its new messages. It may already be on. Some SDK helpers and tool runners add the `thread` field themselves, so a code search can come up empty while threads are in use. The Message Threads documentation says which helpers do this.

The dependable check is to look at a request as it is actually sent, for example the second call of a buyer conversation, and see whether `thread` is in it before planning any change.